**Q: Users blocked from our Zoom app. Where do I look?**

Look at the account admin's Zoom Marketplace policies. That is the check recommended by the Zoom plugin for Claude, a partner-built plugin in Anthropic's `knowledge-work-plugins` GitHub repository, in its guide "Enterprise App Deployment (Account-Wide Install / Approval)". The guide's wording is: "If users are blocked, check account admin Marketplace policies."

This is one of three common fix patterns that the guide gives for deploying a Zoom app across a company. The other two are confirming that the app is configured for the right audience and install flow, and confirming that required scopes are approved, with users re-consenting if the scopes changed.